After a year on the Claude API, a language-learning app that explains photos of foreign street signs and menus is moving its Messages API calls to Claude Models on Google Cloud (Google managed). Its current code passes photo links and sometimes bundles many pictures from a trip into one request.

Two things in that code need attention. First, the Google managed offering takes only base64 image sources, so each `image` content block must carry the encoded picture in the request body instead of a `url` source or a Files API `file_id`. Second, the request size limit is lower than the Claude API's, so a bundle that fit before may need pre-resized images or a split into several requests.

The model choice is unaffected by vision support: all models remain available for images through the Messages API on Claude Models on Google Cloud (Google managed).